**Why Claude Code paused and asked you to write a few lines**

Claude Code may halt mid-task with a message like this one:

```text
● Learn by Doing

Context: The upload form is in place and calls validateFile() before accepting a file. Size and type checks work for images, but the switch statement has no handling for documents yet.

Your Task: In upload.js, implement the case "document" branch inside validateFile(). Look for TODO(human).

Guidance: Decide on a size limit for documents and whether the file extension has to match the MIME type. Return {valid: boolean, error?: string}.
```

The message covers the existing work, the piece to implement, and the considerations to weigh. Claude waits until you fill in the code at the `TODO(human)` comment and report that you have finished. It then offers a single `Insight` on what you wrote and carries on. This hand-off belongs to the built-in Learning output style.